# Timeline: key dates for the Claude Fable 5.2 launch offers

Anthropic's limited-time launch offers give eligible paid Claude subscribers extra usage of Fable 5.2, Fable 5.1, and Fable 5. One offer is a week of included Fable models. The other is Fable limit resets, which give back spent Fable usage.

**November 9, 2026: launch.** Fable 5.2 arrives and both offers start. On Pro plans and standard Team seats, nothing switches automatically: the default model stays the same, and a Fable model has to be selected in the model picker.

**November 9 to 16, 2026: the included week.** Pro and standard Team users can put up to 50% of their weekly usage limits toward Fable models. Fable 5.2, Fable 5.1, and Fable 5 run through limits more quickly than other Claude models do. Settings > Usage is the place to monitor this, and a user who has a Fable reset should apply it if Fable usage runs out before the week is over.

**November 16, 2026 at 11:59 pm PT: the week closes.** For Pro plans and standard Team seats, three things happen. Fable models go back to usage credits and stop drawing on weekly plan limits, any remaining part of the 50% allowance is lost with no carryover, and an unused reset expires.

**March 8, 2027 at 11:59 pm PT: the longer-lived resets expire.** This deadline applies to Max plans, Ultra plans, and premium seats on Team and legacy seat-based Enterprise plans. Resets still unused at that moment lapse. The expiry date is displayed next to the resets in Settings > Usage.